Marcus, a paralegal, says that Claude asked to search his mailbox yesterday and that he said no. His administrator, curious how often people turn such requests down, looks through the Microsoft 365 call records in the collector and finds nothing for that moment.

Nothing is missing. Claude Desktop on 3P records a `builtin_m365_call` event only for approved tool calls to the local Microsoft 365 connector, the server that runs on the user's device and calls Microsoft Graph. A call that the user declines produces no such event. It shows up in the session's telemetry instead, as a `tool_decision` event with `decision` set to `reject`. To see refusals like the one Marcus describes, the administrator looks for those `tool_decision` events.